**`content_block_delta` carrying a citation**

`content_block_delta` is the streaming event that delivers both text and citations for a content block in the Claude Messages API. When it carries a citation, its `delta` has type `citations_delta` and a `citation` object:

```sse
event: content_block_delta
data: {"type": "content_block_delta", "index": 0,
       "delta": {"type": "citations_delta",
                 "citation": {
                     "type": "char_location",
                     "cited_text": "...",
                     "document_index": 0,
                     ...
                 }}}
```

The event falls between `content_block_start` and `content_block_stop`, together with `text_delta` events that share the same `index`.